Anthropic, by its own account, operates the Claude Platform that Google Cloud customers can use, and it describes what is available there as the full platform. The claim appears on Anthropic's page for the webinar "Build Agents with the Claude Platform on Google Cloud," dated November 17, 2026. The offering's name carries the operating arrangement in its parenthetical: Claude Models on Google Cloud (Anthropic managed).